**Can I use `anthropic-ratelimit-requests-reset` to schedule my retry after a Compliance API remote session 429?**

Not when the 429 came from the remote session endpoints' second request budget. Remote sessions run in the cloud, and their endpoints carry that extra budget on top of the shared Compliance API limit of 600 requests per minute for each parent organization.

On a 429 from the second budget, any `anthropic-ratelimit-*` headers describe the shared limit. The reset timestamp and remaining count therefore say nothing about the budget that actually refused you. The `retry-after` header doesn't fill the gap either: it is always `1`, a minimum wait rather than the real reset time.

Wait the one second, retry, and back off exponentially if the 429 comes back.